Finding `sesn_local_01…` at the start of a session ID tells you that a self-hosted Claude Managed Agents server created the session with its ID marker at the default. The reverse inference doesn't work: `sesn_01…` appears on the hosted service, and also on a self-hosted server configured with no marker. The marker comes from `server.id_marker` (`CMA_SERVER__ID_MARKER`), where `local` is the default and inserts the word, and `none` leaves it out.